Support tickets at a language-tutoring company follow no pattern: some teachers connect the service to Claude on the first try, and others fail and then succeed minutes later. The developer, Sana, checked her remote MCP server's OAuth token endpoint, found it typically answers in about seven seconds, and ruled it out because that is inside the allowed time.

It is still the likely cause. Claude waits up to 10 seconds for discovery, registration, and token endpoints and up to 30 seconds for refresh token requests, and treats a missed window as a failure. Those figures are cutoffs, and developers should aim well under them. A token endpoint that takes several seconds to respond produces intermittent connection failures for users.

Sana should treat seven seconds as a problem and reduce it. She can also check that no reverse proxy, API gateway, or WAF is holding the response.